**Can I switch preserved thinking off for one request? Something like a `false` flag?**

There's no off state to select: preserved thinking is always on for the Claude models that support it, in both the Messages API and Managed Agents. The feature determines whether Claude can use a thinking block, meaning reasoning from an earlier turn, that your code sends back.

What varies is whether your model has the feature at all. Only select Claude models support it, and each platform has its own set. The Claude API lists nine models, Claude Platform on AWS lists seven, and Amazon Bedrock lists four. Look at the pairing of model and platform: where that pairing supports preserved thinking, it is always on.